After launching a trivia-night question generator in one AWS Region, a developer ticked "retention mode set" on his checklist and moved on. The product, sold to pubs and running Claude Fable models on Amazon Bedrock, now sends traffic to several Regions, and he assumes the single tick still counts.

It counts for one Region. `aws bedrock put-account-data-retention` takes `--mode aws_review` and a `--region` value, and it sets the retention mode of the platform's AWS account in the Region named. The pubs are end customers without Enterprise Frontier Safeguards (EFS), the feature that keeps retained prompts and responses in customer-controlled storage. Serving such customers Claude Fable models or Claude Opus 5.6 requires the mode in each Region in use.

With `REGIONS` holding his space-separated Region list, a loop handles it:

```bash
for REGION in $REGIONS; do
  aws bedrock put-account-data-retention --mode aws_review --region "$REGION"
done
```